**Q: Building error handling for Claude API batch jobs. Which kinds of error can an individual request come back with?**

When a line in the Message Batch results file has `result.type` equal to `"errored"`, the nested error object at `result.error.error` is a `BetaErrorObject`, and it can be any one of nine kinds:

- `BetaInvalidRequestErrorObject`
- `BetaAuthenticationErrorObject`
- `BetaBillingErrorObject`
- `BetaPermissionErrorObject`
- `BetaNotFoundErrorObject`
- `BetaRateLimitErrorObject`
- `BetaGatewayTimeoutErrorObject`
- `BetaAPIErrorObject`
- `BetaOverloadedErrorObject`

These are per-request outcomes inside the `.jsonl` file streamed by `GET /v1/messages/batches/{message_batch_id}/results`, so a single file can report them line by line next to successful results. Use the line's `custom_id` to find which of your requests hit the error. Canceled and expired requests are separate result types and carry none of these objects.